# Rollout checklist: network and host readiness for Claude Desktop SSH sessions from Windows

Work through this list before Windows devices running Claude Desktop start opening SSH remote sessions with the OpenSSH client, `ssh.exe`. From Claude Desktop 4.16336.0, that client is the default for new hosts.

**On the device**

- [ ] Firewall and endpoint security rules let `ssh.exe` connect outbound in every place where Claude Desktop is allowed to. Skipping this produces a misleading failure: `ssh.exe` starts, its connections fail or time out, and the error implicates the network or the host. Claude Desktop doesn't fall back to its built-in SSH client in that case.
- [ ] Each user's `~/.ssh/config` is accepted by `ssh`, since a rejected file makes connections fail. Run the test below as the user, in a Command Prompt window, substituting your host. Printed host settings mean that the file passed. When the client under test isn't the first `ssh` on the `PATH`, call it by its full path.

```
ssh -G build01.corp.example.com
```

**On the host**

- [ ] Any per-user login limit leaves room for several concurrent sign-ins. Count at least two for each connect or reconnect, one more for every terminal, and at least one more each time when the host runs Windows. They all stay open together.

**Between the device and the host**

- [ ] Load balancers route all of one device's connections to a single machine.
- [ ] Round-robin DNS meets the same requirement. The several sign-ins that make up one Claude Desktop connection have to land on the same machine.